Only finished calls are noticed by the waiting and collecting code in Anthropic's async tool loop tutorial for the Claude Messages API, so new output from a tool that is still running goes unhandled until that code is extended. The results helper needs work as well: it has to know whether a result is a call's first running result or a later update, and `status` is identical in both. An update that the helper skips is kept, with no request sent. These changes are what it takes to add progress updates.